ITPM and OTPM, the Claude API's input and output tokens per minute limits, have identical values for each Opus, Sonnet, and Haiku group: Claude Opus 5.6/5.5, Opus 5, Opus 4.x, Sonnet 5.6/5.5, Sonnet 5, Sonnet 4.6, Haiku 5.5, and Haiku 4.5.

| Usage tier | ITPM | OTPM |
| --- | --- | --- |
| Start | 2,000,000 | 400,000 |
| Build | 5,000,000 | 1,000,000 |
| Scale | 10,000,000 | 2,000,000 |

Every group receives these amounts as its own separate set of limits.